A restaurant's kitchen-prep assistant on Claude Haiku 5.5 keeps only the most recent turns of a shift-long chat and rewrites a pinned menu on every turn. The team has not adopted any betas.

Preserved thinking on Claude Haiku 5.5 checks each `thinking` block against everything sent before it, so both habits invalidate reasoning. Rolling truncation, a pinned document rewritten every turn, tail-kept compaction and background compaction are Tier 3 (Recurring) causes. Without the `compact-2026-09-04` beta (on-demand compaction), none of them has an append-only client-side form.

Measure the drops first, then decide between two options:

- Send `drop_block` from the swap onward, so mismatched blocks are dropped instead of failing the request.
- Strip the thinking from the turns that are kept.

Dropped blocks aren't billed, but re-creating the lost reasoning can increase output tokens. With the beta, keep-tail and background compaction become append-only.